**Q: I assumed I have to set the `anthropic-beta` header by hand on my Claude SDK client to use an experimental feature. Is that right?**

No, the SDK builds that header for you. You hand the Claude SDK the beta's name, and it sends the `anthropic-beta` header on the request. The option that accepts the name is `betas` in Python, TypeScript, Ruby and PHP. C# and Go capitalize it as `Betas`, Java uses the method `.addBeta()`, and Rust has `.add_beta()`. In Python, for instance, passing `betas=["context-management-2025-06-27"]` to `client.beta.messages.create` enables the context editing beta with no manual header code. Writing out `anthropic-beta` yourself is what you do when you send raw HTTP requests to the Claude API.